Verbose handling code, errors dealt with at a level of abstraction that can do nothing about them, tedious propagation and a poor fit with lambdas are drawbacks that the Anthropic Java SDK avoids for Claude API callers. The last two stem from the function coloring problem. All four belong to one Java language feature, checked exceptions, and so the SDK does not use them.